# Worked example: four GKE clusters, four migration plans

A platform team runs self-hosted Claude Managed Agents on four Google Kubernetes Engine (GKE) clusters. On each, the sandboxes still use the Agent Sandbox add-on's `v1alpha1` API and have to reach `v1beta1`. The GKE version decides the plan, and it also decides which maintenance exclusion (the GKE setting used to hold automatic upgrades) to configure.

**Cluster A, on 1.35.2-gke.1269000.** This version is earlier than 1.36.3-gke.1767000, so GKE serves `v1alpha1`. The team holds upgrades and then moves. On 1.35 the exclusion is `no_minor_upgrades`.

**Cluster B, on a 1.36 patch earlier than 1.36.3-gke.1767000.** GKE serves `v1alpha1` here too, so the order is again hold and then move. The exclusion is different: an earlier 1.36 patch calls for `no_upgrades`, and GKE limits how long that can last.

**Cluster C, on 1.36.3-gke.1767000.** From this version up to, but not including, 1.37.2-gke.1325000, GKE serves both APIs and sandboxes that haven't moved can break. The team holds upgrades with `no_minor_upgrades` and moves immediately. Had this cluster been on a 1.37 version before 1.37.2-gke.1325000, the urgency would be the same, but the exclusion would be `no_upgrades`.

**Cluster D, on 1.37.2-gke.1325000.** GKE has removed `v1alpha1`, so no sandbox starts without the move. Even so, the move isn't where the team begins. This version and later ones need the cluster recovery procedure.

For clusters A, B and C, the team records each exclusion's end date, because the move has to be finished before the exclusion ends.